# Design note: "nothing saved" versus "saved with nothing selected" in Cowork monitoring

Cowork's **Content capture** checkboxes, part of OpenTelemetry monitoring on Team and Enterprise plans, can all be clear in two different states.

In the first state, the organization has never saved a selection. The per-device `otlpContentCapture` managed configuration key then decides by itself for the Cowork sessions that follow the key. In the second, an administrator saved a selection with every box clear, and that empty selection counts as set. The **Set by admin** badge on **Content capture** marks the difference, because it shows once a selection is saved.

An organization that sees the checkboxes and has none saved moves to the second state in **Organization settings > Data and privacy**. Under **Monitoring**, the **Save with none selected** button records the empty selection. It appears only after any other changes are saved.

Some activity never consults the device key. When a scheduled task in the cloud starts its own session, that run follows the checkboxes and not the key, and with no saved selection it carries metadata only. A run that continues an existing session is different: it carries what that session carries.

Chats in the unified Claude experience also follow the checkboxes, and content that an administrator selects can be present from a chat's first message. Events still make an incomplete record of chats, because some chats, including Incognito chats, send none. The Compliance API is the tool for that record, and it requires an Enterprise plan.